**What can I configure in the MCP Inspector web client's load test panel?**

I've run plenty of load tests with other tools. Does the MCP Inspector's browser panel let me control rate and step up the load, or is it just a fixed burst?

You get real control. The panel loads either the tool you selected or a scenario that you paste in. You then set the concurrency, the rate, the duration or request count, and a warm-up. An empty rate field means calls go out as fast as possible. For stepped load, enter comma-separated values in **Steps**, stepping either by concurrency or by rate; concurrency steps of 2, 4 and 8 are one example. Choose **Start** once the settings are in place.